# Worked Example: Assembling a Fellowship Application from Skill 9 Outputs

Suppose a postdoc has finished the scientific-problem-selection meta-framework (Skill 9 in Anthropic's bio-research plugin) and is now preparing a fellowship application. Her folder holds eight core documents, one per skill, within a package of about 20-25 pages plus supporting materials.

**Assembling the application.** She follows the framework's advice for grants and fellowships:

1. She starts with `08_Integrated_Plan.pdf` (4-6 pages, Skill 8).
2. Her specific aims come from `01_Problem_Ideation.pdf` (2 pages, Skill 1).
3. Risk mitigation is shown from `02_Risk_Assessment.pdf` (2 pages, Skill 2).
4. Impact is demonstrated from `03_Impact_Assessment.pdf` (2 pages, Skill 3).
5. The timeline is drawn from `05_Decision_Tree.pdf` (1-2 pages, Skill 5).

Three core documents are not named in that advice: `04_Parameter_Strategy.pdf` (2 pages), `06_Adversity_Playbook.pdf` (2-3 pages) and `07_Problem_Inversion.pdf` (1-2 pages).

**The reading behind the documents.** Skill 9 directed her to PubMed at six points. Her Skill 1 searches covered generality, precedents and competition, and her Skill 2 searches covered technical feasibility, biological evidence and benchmarks. For Skill 3 she looked up field exemplars, evaluation frameworks and benchmarks, and for Skill 8 she gathered communication models and comprehensive references. Those four skills all feed the application.

The remaining two search points belong to documents outside the grant advice. Skill 4 had her study successful parameter choices and cautionary tales, while Skill 6 had her find productive pivots and upgrade examples.